A budget owner wants the ten Claude projects with the highest list-price usage in August, largest first. She assumes that she will have to sort the rows herself.

Get Project Usage, the beta Claude API endpoint `GET /v1/organizations/analytics/projects` (Claude Enterprise plan, `read:analytics` key scope, new projects experience), ranks them for her. The `order` parameter is the sort direction, `asc` or `desc`. It defaults to `desc` when `order_by` names a metric, giving a top-N ranking, and to `asc` for the endpoint's sort column, `project_id`.

```bash
curl -G https://api.anthropic.com/v1/organizations/analytics/projects \
    -d 'starting_date=2026-08-01' \
    -d 'ending_date=2026-09-01' \
    -d 'order_by=attributed_list_price' \
    -d 'limit=10' \
    -H 'anthropic-version: 2026-10-21' \
    -H "Authorization: Bearer $ANTHROPIC_API_KEY"
```

Adding `order=asc` would put the smallest first. The direction applies to `order_by`, or to the default sort field when `order_by` is omitted. Sorting by this metric requires `starting_date`.